An application that sends images along with text, needs a 1M-token context window, and wants text replies of up to 128K tokens from the synchronous Messages API fits within the specifications of Claude Fable 5. Output from Claude Fable 5 is text only. January 2026 marks the point through which Claude Fable 5's knowledge is most extensive and dependable, known as its reliable knowledge cutoff, and the same month is its training data cutoff.